**Only 100 results came back from the Compliance API remote sessions list. How do I get the rest, and can I decode the page token to jump ahead?**

The default `limit` on `GET /v1/compliance/apps/sessions/remote`, which lists Cowork sessions in Anthropic-managed cloud environments, is 100 sessions per page. You can set it anywhere from 1 to 500.

For more results, take `next_page` from the response and send it back as `page`:

```
GET /v1/compliance/apps/sessions/remote?limit=500&page=<next_page>
```

Repeat until `next_page` is null, which marks the end. Pagination runs forward only. Don't decode the token: it is an opaque string that clients should not parse or interpret, because its format may change without notice.